While reviewing a colleague's pull request for an events app, Kenji notices hand-typed strings standing in for failure cases and video quality levels. He wonders whether the video library already defines names for these, and what else it defines.

The partner-built Zoom plugin in Anthropic's knowledge-work-plugins GitHub repository covers this in the React Native module map of its video-sdk skill. The map lists types and enums (an enum is a fixed set of named values) as one area of the Zoom Video SDK for React Native, with three kinds of content:

- join/init config types
- an event enum/type map
- error, status, permission and resolution enums

Kenji can point his colleague to the error and resolution enums. The same area of the map is where the join and init configuration types and the event definitions are listed.